Shipment-delay summaries at a flower wholesaler come from a Claude tool in AWS, and its developer must tell the AWS admin what to run so that Anthropic can verify the account.

In Anthropic's Verification Portal, she clicks **Link account**, selects AWS, enters the 12-digit account ID, and answers **Which kind of AWS account is this?** The portal then shows the setup for that account, and **Or use the AWS CLI** reveals the commands to forward.

An AWS account admin runs the setup, which gives Anthropic a role named `AnthropicVerification`. Its only permission is to read its own definition.

Some AWS cases take another route. A link to get Enterprise Frontier Safeguards or zero data retention on Amazon Bedrock starts from AWS, and an AWS GovCloud (US) account or its associated standard account calls for contacting the account team before linking.